Harmless-looking tool calls that come back denied under `auto` in the Claude Managed Agents beta may have nothing to do with risk. The server can deny a call without reaching a determination, for instance once the organization hits a spend limit or has no credits left. Such an event's `evaluation` looks like this:

```json
{"type": "auto", "evaluated_permission": {"type": "deny", "reason_code": "indeterminate"}}
```

That same code, `indeterminate`, shows up on an `ask` outcome too, where it marks an undecided call waiting for your approval.